Three months ago, a controller at a construction firm agreed to have a partner tool's Claude usage charged to the firm's Anthropic account, with a monthly cap. The team now uses the tool more than planned, and he wants to raise the cap. He also wants to know how to end the arrangement if the team drops the tool.

Both actions are on the Linked platforms page in the Claude Console. The arrangement is Anthropic's linked billing, a beta feature that lets a customer pay for Claude usage in a partner's product from its own Claude Platform organization. Although the link is first created from the partner's product, where the monthly spend limit can be set, the limit is changed on the Linked platforms page. The same page is where he unlinks, which he can do at any time.